Having spent a morning hunting for a health-data switch, a developer on a hospital's discharge-instructions tool gives up and asks who can turn it on. The tool will send protected health information (PHI) to Claude in Microsoft Foundry.

What she needs is the HIPAA configuration, which must be enabled on the Azure subscription for HIPAA readiness, Anthropic's arrangement for organizations that handle PHI. She requests it through the hospital's Anthropic account team. Requirements and covered features are described in the HIPAA Implementation Guide at trust.anthropic.com/resources.

The configuration is only one requirement. The hospital also needs a Business Associate Agreement (BAA) with Anthropic and, for deployments hosted on Azure, a BAA with Microsoft. HIPAA readiness doesn't cover Claude Code through Microsoft Foundry, so PHI stays out of those sessions, and she reviews the other exclusions before sending any.